**The connector's connected and my tools are listed, which is a relief. What's a proper end-to-end check that a tool call really works in Claude?**

Make a real call from a chat. With your MCP server added to Claude as a custom connector by its URL:

1. Turn the connector on in the chat from **+ > Connectors**.
2. Ask for something that needs one of your tools.
3. Approve the call when Claude asks.

Then verify both ends. On your server, confirm that the request arrived with the arguments you expected. In Claude, confirm that the result reads well. The test covers both the input your server receives and the output the user sees.